Leaving Claude Opus 4.1 for Claude Opus 5.6 means clearing out older tool code. Delete anything that uses the `undo_edit` command, and retire the `text_editor_20250124` type together with its name, `str_replace_editor`. If `code_execution_20250522` is in use, an upgrade to `code_execution_20260521` is worth considering too. For the text editor tool, Claude Opus 5.6 takes no version other than the one in this Python declaration:

```python
tools = [{"type": "text_editor_20250728", "name": "str_replace_based_edit_tool"}]
```